Environment variables are the place to keep a Claude API key, and `ANTHROPIC_API_KEY` is the variable to set. A key typed directly into source code can leak, and the outcome is a 401 `authentication_error`, which is not retryable. If both `ANTHROPIC_API_KEY` and `ANTHROPIC_AUTH_TOKEN` are set, the API key wins over the token, so a stale key fails even when the token is valid. Unset whichever one is not meant to be used.